**`settings.local.json` in the HR Plugin**

`settings.local.json` is the file that a user creates to personalize Anthropic's HR Plugin. Its location depends on the product. In Cowork, it can be saved in any folder shared with Cowork via the folder picker, and the plugin finds it automatically. In Claude Code, it is saved at this path:

```
human-resources/.claude/settings.local.json
```

If the information is not configured, the plugin asks for it interactively.